**I'm curious whether our IP allowlist also guards the page where admins edit the allowlist. Does a change to that get logged anywhere?**

It does, on the Compliance API activity `org_ip_restriction_updated` in the feed at `GET /v1/compliance/activities`. The optional boolean `ip_allowlist_console_enforced` describes the setting after the change. When it is `true`, the organization's IP allowlist also applies to its IP allowlist settings page. When it is `false`, people who can change the allowlist may open that page from any address. You will see the field only on some update activities: it is absent when the change was not to this setting, and it is absent for activities recorded before the field was added.